The `meeting-sdk/linux` skill in the partner-built Zoom plugin for Claude names three requirements that it is meant for. The first is a visible bot that joins a real Zoom meeting. The second is a bot that records raw media itself. The third is a bot that, after joining, triggers a cloud-recording workflow managed by Zoom. The skill covers bots built with the Zoom Meeting SDK on Linux.